A manufacturer may run a system for which no connector exists and still have Claude draft quotes or compile production reports from its data. The method is to export from that system on a regular basis and save the files to Microsoft 365, where Claude works from them. Anthropic describes this route for users of its Claude for Manufacturing plugin.